**Changing a fixed field partway through a message thread**

Suppose a conversation on the Claude API was created as a message thread (a Messages API beta for server-held conversations, header `message-threads-2026-08-12`) without `fallbacks`, and a later continue request adds it. The API rejects that request with a 400. You can restore consistency by leaving fixed fields as they were on earlier requests. If the change is one you need, begin a new thread with `"thread": {"type": "create"}`. The `error_code` for this situation is `thread_fingerprint_mismatch`.